**Q: People chat with AI Companion in Zoom's side panel. Can I pull those conversations out programmatically?**

A: Yes, through Zoom's Conversation Archives API, which archives AI Companion panel conversations. The AI Companion Integration guide in the partner-built Zoom plugin for Claude (anthropics/knowledge-work-plugins) marks this API as new in September 2025. Archives are fetched from `https://api.zoom.us/v2/users/{userId}/conversation_archive`, with the access token sent in an `Authorization: Bearer` header:

```javascript
async function getConversationArchives(userId) {
  const response = await fetch(
    `https://api.zoom.us/v2/users/${userId}/conversation_archive`,
    {
      headers: { 'Authorization': `Bearer ${accessToken}` }
    }
  );

  return response.json();
}
```

The guide describes API access to the panel as limited to archives, and it notes that most panel features are not available via API.